**Q: Am I right that a brief from Anthropic's customer-research skill says what's still unconfirmed and who could verify it?**

Yes, and the last two headings of the brief template handle it. The customer-research skill, part of the customer-support plugin, has Claude write up results as a structured research brief. Under Gaps & Unknowns, Claude lists what couldn't be confirmed and what might need verification from a subject matter expert. Recommended Next Steps then covers three items:

```
### Recommended Next Steps
- [Action if the answer needs to go to a customer]
- [Action if further research is needed]
- [Who to consult for verification if needed]
```